**The 20-item page limit when listing memories on Amazon Bedrock**

No more than 20 items come back per page when a list operation is asked to include the text of each result. This cap holds on the beta memory endpoints of the Claude API on Amazon Bedrock, which work with memories, the text documents kept at paths inside a memory store. List operations omit `content` by default because they use `basic`. The setting that adds the text, and with it the 20-item cap, is the query parameter `view=full`.